Mei, a freelance web developer, wants Claude to tidy one configuration file and explain what changed. She has heard about runs that coordinate hundreds of agents and wonders whether she ought to set one up.

For this job a single agent in Claude Code is the right choice. A single agent fits when the task fits in one context window and doesn't need independent verification, and most tasks are like that. The heavier options serve other needs. Subagents suit a few specialized workers whose lead agent adapts the plan as results arrive. A dynamic workflow, a JavaScript script that spawns many subagents, suits work that outgrows one context window, needs verification that can't be skipped, or will be repeated. Many subagents also use substantially more tokens. Mei's file meets none of those conditions, so she simply asks one agent to do it.